**Registering redirect URIs on a Claude Platform OAuth app**

Redirect URIs are the addresses that `auth.claude.com` sends a person's browser back to during approval in Claude Platform OAuth (beta). Each app can register up to 10. Every one must use HTTPS and must contain no fragment (the part after `#`). Local-development URIs on `localhost`, `127.0.0.1`, or `[::1]` are the exception to HTTPS and may use HTTP.

```
https://app.example.com/callback        meets the rules
http://127.0.0.1:8080/callback          meets the rules (local development)
http://app.example.com/callback         breaks the HTTPS rule
https://app.example.com/callback#done   breaks the fragment rule
```